Before trusting an accuracy number, a statistician on a product team asks two things: will the test questions change each time they are loaded, and who decided the right answers?

For the `desk_agent` eval behind the Claude Cookbooks latency cookbook, the questions are fixed. Its 154 auto claims tasks in `data/final/` comprise 50 letters, 54 quotes and 50 pre-screens. They were generated once from a fixed seed, which is recorded in `meta.json`, and loading them never generates anything.

The answers come from a solver, a program that applies the rules of the policy manual the assistant is given. It computes each answer key, so every key follows from the manual and from the task's own material. The statistician can therefore trace any expected answer back to text the assistant had access to.